A hotel group is choosing where its housekeeping agent's model calls should go, and its reporting script reads a user label from each request body. The developer needs to know which destinations would keep the script working.

For a self-hosted Claude Managed Agents server, the field is `metadata.user_id`, which holds `cma-server` unless `inference.metadata.user_id` sets another identifier. Its presence depends on the destination.

| Destination | `metadata.user_id` |
| --- | --- |
| Claude API | Sent |
| Microsoft Foundry | Sent |
| Model gateway that accepts the same requests as the Claude API | Sent |
| Amazon Bedrock | Never sent |
| Claude Models on Google Cloud (Google managed) | Never sent |
| Model gateway that takes another request format | Never sent |

On the last three, the script would find no such field to read.